A florist in another city heard about an arrangement-description writer still under trial and asked its developer to let her shop pay for its own Claude usage right away. The tool uses Linked billing, a Claude Platform feature in beta on the Claude API through which customers link their organizations to an app and Anthropic charges them for the requests billed to them.

The developer looked for a switch to admit everyone and found **Who can link** fixed at **Test users only**. That value can't be changed until the app is live. For now, the florist can link only if she is added to the app's **Test users** list. When the app's status on the Claude Console's OAuth apps page reads **Active**, the app is live and any eligible customer can link to it.